The "Code Review cost" card on the Claude Code Review analytics dashboard (claude.ai/analytics/code-review) reports how much has been spent on Code Review so far this month. An amount appears on the card only while the current month is selected. As with other cost figures in analytics, the number can differ from the invoice, and the Anthropic bill is the accurate record.